**Which version numbers mark the license switch in C#?**

*Filling in a dependency spreadsheet for our .NET project. It uses `Anthropic` plus `Anthropic.Bedrock` and `Anthropic.Aws`. At what version does each become Apache licensed?*

For the Claude API C# SDK there are two numbers to record. The main `Anthropic` package goes from the MIT License to the Apache License, Version 2.0 at 13.0.0, its first version to use API version `2026-10-21`. The companion packages switch in their own 1.0.0 releases: `Anthropic.Bedrock`, `Anthropic.Vertex`, `Anthropic.Foundry`, `Anthropic.Aws`, `Anthropic.GoogleCloud`, and `Anthropic.Mcp`. Releases before those stay under MIT. Version 1.0.0 of each companion package needs `Anthropic` 13.0.0, so upgrade them together. The license change itself requires no code edits.